Valuing a company through a discounted cash flow (DCF) model, a set of comparable companies and precedent transactions is the job given to one stage of Anthropic's initiating-coverage skill. That stage is Task 3, titled Valuation Analysis. The skill belongs to the equity-research vertical plugin in the anthropics/financial-services repository on GitHub, and the detailed workflow for the stage can be found at `plugins/vertical-plugins/equity-research/skills/initiating-coverage/references/task3-valuation.md`.